**Q: Client-side fallback middleware for the Claude API, fast mode request, entries list only a model. The retry came back 400. What's going on?**

When an entry leaves `speed` out, the SDK middleware retries the refused fast mode request at `"fast"`. If the fallback model has no fast mode, that retry returns a 400 error. Set `speed` to `null` on the entry to retry at standard speed.

The middleware does have a recovery step, but for different errors. If that retry gets a 429 or 529 error instead, the middleware sends it one more time without `speed`. An entry that explicitly sets `"fast"` gets no such step down: it stays fast only.